One small studio runs a wine-pairing bot and a catalog-tagging service on Claude Platform under the same organization. The bot's long chats would benefit from uploading less each turn. The lead developer hesitates, wondering whether switching on a new option for the bot changes anything for the tagging service.

The option is message threads, a beta of the Claude Messages API. Requests add a `thread` field and the `message-threads-2026-08-12` beta header, and after the first turn they carry only new messages. Message threads are not ZDR eligible (ZDR means zero data retention), but that status belongs to the thread feature alone. Using threads does not affect the organization's use of other ZDR eligible features.

The bot can start its chats with the field below, and the tagging service needs no change on that account.

```json
"thread": {"type": "create"}
```